# Briefing: Building a Skill on doc-extract

This briefing is for developers adding a skill to Anthropic's Claude for Healthcare plugin who need document text from the shared doc-extract skill.

Existing skills show two patterns. The fhir skill, among others, invokes doc-extract's `scripts/extract.ts` directly. The contracts skill instead imports the functions, and its ingest caching stays on the contracts side. A skill already running in bun TypeScript can follow the import pattern rather than shelling out:

```ts
import { extract, resolveLit } from "../doc-extract/scripts/extract";
const lit = resolveLit([myRoot]); // also checks myRoot/node_modules/.bin/lit
const text = extract(lit, "/path/to/file.pdf"); // string | null
```

The return type of `extract` is `string | null`, and `resolveLit([myRoot])` additionally checks `myRoot/node_modules/.bin/lit`.

Tables deserve attention in whatever the skill does with the text. According to doc-extract's own caveat, a table with multiple value columns (option A vs option B, in-tier vs out-of-tier) may be extracted with its columns interleaved line by line. Pieces of neighboring cells alternate, and one cell's wording can even appear in the middle of a sentence from the adjacent column. The values themselves usually come through, while their column assignment can become ambiguous.

The prescribed check has two conditions: the answer comes from one column of a multi-column table, and the document contains no redundant restatement of the value. When both hold, the original page should be read before the value is treated as ground truth. The `=== [page N] ===` anchor in the extracted text gives the page number, and passing it to the Read tool's `pages` parameter (for example `pages: "37"`) renders just that page to vision instead of the entire document.